**Reviewing a colleague's script for the Claude Code self-hosted orchestrator. What do the `--scm-connector-*` flags mean?**

They configure the SCM connector, a link meant to reach an internal GitHub Enterprise Server host. The connector isn't available, so all five should stay unset:

- `--scm-connector-host <host[:port]>`: the GitHub Enterprise Server hostname. The port defaults to `443`.
- `--scm-connector-id <n>`: the numeric ID of your organization's GitHub Enterprise Server connection, required with the host flag.
- `--scm-connector-provider <slug>`: the provider path segment, default `ghe`, matching `^[a-z0-9-]{1,32}$`.
- `--scm-connector-ca-file <path>`: an extra CA bundle in PEM format.
- `--scm-connector-host-rewrite <from>=<to_host:to_port>`: for end-to-end testing only. It redirects the TCP connection while keeping the Host header and TLS SNI.

Self-hosted environments are in public beta on Team and Enterprise plans.